**I'm an Owner on our Team plan. My understanding is that I can limit members to the shared cloud environments when they use Claude Code on the web. Do I have that right?**

You do, for new sessions. Since the week of December 14–18, 2026, Owners on Team and Enterprise plans can turn off personal cloud environments in Claude Code on the web. With personal environments off, members can start new sessions only in environments that are shared with the organization. Anthropic named Owners as the role that can make this change.